**Checking which memory Claude Code is working from**

Claude Code merges `CLAUDE.md` instruction files from several places: `~/.claude/CLAUDE.md` for every project on the machine, the one in the repository root for the current project, and subdirectory files that load on demand when Claude reads files there. With that many possible locations, a developer may want to confirm what is in play during a session. The way to see the memory that Claude is using is to run `/memory`.